**Q: Am I right that an MCP app widget can see both what Claude passed into a tool and what the tool returned?**

Yes. The `App` class from `@modelcontextprotocol/ext-apps`, which a widget uses inside its iframe, has one handler for each. The `build-mcp-app` skill in the `mcp-server-dev` plugin lists both as running from host to widget, the host being the chat application that renders the iframe.

`app.ontoolinput` receives the tool's input arguments, meaning what Claude passed when it called the tool. `app.ontoolresult` receives the tool's return value. Each is set by assigning a function, as in `app.ontoolinput = fn` and `app.ontoolresult = fn`, and the skill says to set handlers before calling `await app.connect()`.